# Configuration review: turning off auto-compact for a whole project

A pull request adds this to a repository's Claude Code project settings:

```json
{
  "autoCompactEnabled": false
}
```

**Comment 1: this removes a default safeguard.** Auto-compact summarizes the conversation automatically. Claude Code ships with it on, and it normally prevents `Prompt is too long`, the error raised when the conversation plus attached files outgrows the model's context window. With it off, each developer has to run `/compact` before the window fills.

**Comment 2: what teammates will see.** An interactive session will show `Context limit reached · /compact or /clear to continue`. Scripts that use `-p`, and the transcript, will show `Prompt is too long`. Anyone with `DISABLE_COMPACT` set sees only `/clear` named in the interactive line.

**Comment 3: the hint will be missing.** A user who turns auto-compact off in their own user settings gets a longer line on v2.1.235 or later:

```text
Context limit reached · /compact or /clear to continue · auto-compact is off · /config to turn it on
```

Claude Code prints that hint only when changing `/config` would have an effect. The **Auto-compact** toggle there writes `autoCompactEnabled` to user settings, and project or managed settings take precedence over that scope. With this change merged, teammates get no hint, and the toggle won't take effect for them. The hint is likewise absent when `DISABLE_AUTO_COMPACT` or `DISABLE_COMPACT` turned the feature off.

**Requested change.** Remove the project-level value. Developers who want auto-compact off can choose that in `/config` or with `DISABLE_AUTO_COMPACT`, turn it back on the same way if the error starts appearing, or compact manually in time.